Copying a working JSON snippet into an infrastructure repository, an engineer at a bus operator keeps the line `"type": "mcp_toolset"` and wonders how to express it in HCL, Terraform's configuration language. The agent reads a GitHub backlog for the timetable app.

With the Terraform provider, a Claude Managed Agents agent is an `anthropic_beta_agent` resource. The toolset for a Model Context Protocol (MCP) server, part of the beta MCP connector, goes in its `tools` argument. The `type` line disappears, and `mcp_toolset` becomes the key of a nested object:

```hcl
tools = [
  {
    mcp_toolset = {
      mcp_server_name = "github"
      default_config  = { enabled = false }
      configs = [
        { name = "list_issues", enabled = true },
      ]
    }
  },
]
```

This turns the server's tools off by default and enables `list_issues`. The value `github` must match the `name` of a server that the agent declares.